The halt rule of the Claude API's browser use tool (`browser_toolset_20260801`) governs failures inside a batch action, a turn containing several browser calls. Stop at the first call that fails, put your own error text in its result, and answer each later call with `is_error: true` and a fixed halt text. The computer use tool's batch contract applies here too, with two differences: that halt text and the `content` of successful results. A skipped call is answered like this:

```json
{
  "type": "tool_result",
  "tool_use_id": "toolu_01Ez4kLb1nQ2vXo8sJ9pWm3c",
  "toolset_name": "browser",
  "content": "Not executed: an earlier action in this turn failed.",
  "is_error": true
}
```